**A colleague found a deck nobody sent him**

Marcus, a sales trainer on a Claude Enterprise plan, built an onboarding deck with Claude and shared it with everyone in his organization. A week later, someone from another department mentioned stumbling on it while browsing, and Marcus wondered how.

The likely route was Explore, a page in beta on the web and in the Claude desktop app, where coworkers browse shared artifacts. An artifact is work Claude builds beside a chat, such as a deck, with its own page and link. One that is shared with the whole organization, an option on Team and Enterprise plans, may appear on Explore.

To keep the deck off that page, Marcus opens Share and turns off Show on Explore. Coworkers then need the link to find it. It remains shared organization-wide, so anyone there with the link can still open it.